**One deletion, seven lost blocks**

Picture ten thinking blocks from ten separate turns with Claude Fable 5.1. A cleanup routine removes the third as uninteresting and replays the rest. Blocks four through ten now fail, so seven pieces of reasoning are invalid in exchange for one deletion. A routine that shuffled the blocks into a different order would be rejected too. The cause is the Claude API's preserved-thinking check, which does not tolerate a gap in the middle or a reorder.